**My key has `write:plugins`, yet uploading a version to an employee's own plugin returns 403. Bad key?**

The key is being recognized. The Claude Enterprise Plugins API returns `401` when the `x-api-key` header is missing or the key is not recognized.

A `403` has two general causes. One is a key that lacks the required scope. The other is a request that uploads to, changes the served version of, or sets the default for a member's plugin or personal marketplace. The served version is the one members receive. Your upload falls under the second cause, since the target belongs to a member. Deleting a member's plugin is allowed.